**What went into that spreadsheet formula?**

A bookkeeping add-on asks Claude to write formulas from plain-language requests. When a formula looks odd, the developer sends a second request saying "explain how you got this," and estimates the extra usage by counting words in the reply.

With adaptive thinking on the Claude API, the developer can work with the reasoning of the original request. Three things are possible:

- **Read it.** Claude's reasoning can be read from thinking blocks, the blocks that carry that reasoning.
- **Stream it.** The reasoning can be streamed, which suits a debug panel beside the sheet.
- **Count it.** The tokens that the reasoning takes can be counted, which replaces the word-count guess.

Anthropic's cookbook entry "Work with thinking blocks" covers all three: using adaptive thinking, reading and streaming Claude's reasoning, and counting its tokens.